**Q: Could someone paste a working curl command for detaching a Claude Tag Bundle from Slack? I learn faster from examples.**

Here is a call to the beta Detach Bundle endpoint of the Claude API:

```bash
curl https://api.anthropic.com/v1/organizations/claude_tag/bundles/$BUNDLE_ID/targets/$TARGET_ID \
    -X DELETE \
    -H 'anthropic-version: 2026-10-21' \
    -H 'anthropic-beta: experimental-claude-tag-2026-10-21' \
    -H "Authorization: Bearer $ANTHROPIC_API_KEY"
```

Set `BUNDLE_ID` to the Bundle's identifier, which starts with `capp_`. Set `TARGET_ID` to the Bundle Target's `btgt_` identifier from Attach Bundle or List Bundle Targets, not to a Slack channel or workspace ID. `ANTHROPIC_API_KEY` holds your API key. On success the response is HTTP 200 with `"type": "bundle_target_deleted"`, and running the command a second time returns 404.